**Writing the start of Claude's answer yourself**

One way to constrain a reply from the Claude Messages API is to supply its opening words and let the model pick up directly from there. You do this by closing the `messages` array with an `assistant` turn, for example:

```json
{"role": "assistant", "content": "The best answer is ("}
```

The technique is called prefill. It works only on models that support it; with any other model, ending the request on a partial `assistant` response causes a 400 error.